Marcus, an IT admin at a brokerage, has been told to roll out Claude's Microsoft 365 add-in against the firm's own cloud. He opens Claude Cowork to look for a setup helper and is unsure what steps lie ahead.

He is looking in the wrong place. The helper, claude-for-msft-365-install from the anthropics/financial-services repository, is a Claude Code plugin, not a Cowork plugin. It walks an IT admin through three tasks: generating the customized add-in manifest, granting Azure admin consent, and writing per-user routing config via Microsoft Graph.

Marcus installs it in Claude Code and then runs its setup command:

```bash
claude plugin install claude-for-msft-365-install@claude-for-financial-services
/claude-for-msft-365-install:setup
```

The first line installs the plugin from the `claude-for-financial-services` marketplace, and the second starts the walkthrough.